**Every time I pick a model with `/model` in Claude Code, does that stick for my next session too, or is it just for this one?**

Claude Code 2.1.153 changed `/model` so that it saves your selection as the default for new sessions, which matches how the IDE behaves. To switch models for the current session only, press `s` in the model picker.

That release also affects custom keybindings. The picker's `d` action was replaced by `s`, so anyone who had customized the `modelPicker:setAsDefault` keybinding needs to rename it to `modelPicker:thisSessionOnly` in keybindings.json.